**Must I paste my tool schemas into the system prompt?**

That step is handled by the Claude API. Supplying `tools` in a request makes the API build a prompt that begins "In this environment you have access to a set of tools you can use to answer the user's question." and continues with formatting instructions. Your definitions follow in JSON Schema form, your own system prompt comes after the definitions, and the tool configuration closes it. The assembled text is known as the tool use system prompt.